More than 700 test questions went through an AI health coach before real participants used it, and the company's own employees asked them while playing personas. Their questions fell into three areas: onboarding workflows, escalations to humans, and specifics of the company's content. Two rounds of scored human evaluation and a set of automated evaluators accompanied this internal testing. The company was Wondr Health, and the system under test was Wonda, the coach it built on Claude with the engineering firm Blank Metal.